**How many tokens did an embeddings request use?**

Token usage comes back in the same JSON object as the vectors when you request Voyage AI embeddings over HTTP from the `/v1/embeddings` endpoint of the Atlas Embedding and Reranking API. That object is marked `"object": "list"` and names the `model`, such as `voyage-4`. Its `data` array contains entries marked `"object": "embedding"`, each pairing an `index` with an `embedding`, the array of floating-point numbers that represents a text. The token count is the field `usage.total_tokens`, shown in this excerpt:

```json
{
  "usage": {
    "total_tokens": 10
  }
}
```